**Non-streaming way to download batch output in C#?**

*Autocomplete shows me `ResultsStreaming` on the batches object. I'm pretty sure there's a plain `Results` sibling for people who don't care about streaming. Where is it hiding?*

It doesn't exist. The Anthropic C# SDK has no `Results` method on `client.Messages.Batches`. The method for reading the results of a message batch is `client.Messages.Batches.ResultsStreaming(batch.ID)`, so the entry that autocomplete offered is the right one. Call it after the batch's `ProcessingStatus` is `"ended"` and consume it with `await foreach`:

```csharp
await foreach (var item in client.Messages.Batches.ResultsStreaming(batch.ID))
{
    Console.WriteLine(item.CustomID);
}
```

Each item is the result of one request in the batch. Items can come in any order, so identify them by `CustomID`, the label that you set on the request.